In the Admin API, `status.type` takes four values for an Amazon S3 bucket that serves as customer-owned storage for Enterprise Frontier Safeguards (EFS, in beta): `pending_configuration`, `available`, `active`, and `draining`. They match the Claude Console statuses **Needs setup**, **Ready**, **Active**, and **Draining**. The Console has two more statuses, each built from a second field. **Failed last check** is an `available` or `active` bucket whose `healthy` field, the result of its latest check, is `false`. **Deleting** is a `draining` bucket whose `removal_started` field is `true`, meaning a delete has begun.